After the Claude API refuses a beta name, a developer can either check platform.claude.com/docs or retry with no beta header at all. Retrying that way has a limit: some beta APIs require their header on every request, as `/v1/tunnels` does with `mcp-tunnels-2026-06-22`. Both remedies are spelled out in the message of the `400` `invalid_request_error` that the API returns when the `anthropic-beta` header, used for experimental features, holds an invalid name or one outside the organization's access.